**Which name belongs on the permission screen**

Tomás designs the approval page for a photo-printing service's Claude connector. His mockup reads "[App name] wants access to your account," and he plans to pull a friendly label from the details the calling app publishes about itself.

The service's authorization server identifies Claude through a Client ID Metadata Document (CIMD). In that scheme, Claude's `client_id` is an HTTPS URL, and the server fetches it during `/authorize` to read Claude's registration details. The friendly label Tomás has in mind is the document's `client_name` field.

He should not use it. The document is self-asserted, so `client_name` is whatever its publisher chose to write. The consent screen should instead name the host of the `client_id` URL as the app asking for access. Tomás updates the template so the placeholder is filled with that host.